**400 error for an unsupported model setting**

A 400 error is the Claude Managed Agents (beta) API's response to a model update containing a setting that the new model doesn't support. The settings in an agent's `model` field, besides the model ID, include `effort`, `speed` and `inference_geo`. When the request is rejected for this reason, the agent is left as it is: it keeps the model and the settings it had before the update was sent.